**Q: So a security review should come before even my first users, not after launch. Correct?**

Correct, by the standard in Anthropic's "The Founder's Playbook: Building an AI-Native Startup." It calls a security review before any user touches your app or solution the minimum responsible threshold for releasing a minimum viable product (MVP). Its reasoning is that shipping a live MVP to real users means real data, real exposure and real consequences if something goes wrong. The guide also points out that slighting security isn't new to AI-native projects. Bootstrapped startups in every era often delayed security considerations until late in the build, sometimes until the verge of production launch.